**Q: Who can see invoices and change spend limits on Claude Enterprise without being an Owner?**

A member whose role is set to "Custom" can, if one of their custom roles includes the Billing admin permission. The level decides what they can do:

- **Can view:** shows plan details, seat counts, invoices, billing addresses, and usage spend.
- **Can manage:** adds changing seats, updating payment methods, editing billing addresses, and configuring spend limits and extra usage.

Either level opens two pages in organization settings: Billing (plan, seats, addresses, and invoices) and Usage (spend limits, credits, and extra usage). Seeing invoices needs only View, while changing spend limits needs Manage.